Technical SEO (search engine optimization), GEO, AEO and AI search readiness are the subjects of a 19-skill plugin on the claude.com marketplace. Three of those labels appear in the plugin's own name, which is SEO & GEO & AEO Optimizer - Automations.app. Its page is found at https://claude.com/marketplace/plugins/seo-geo-aeo-optimizer-automations-app, where the count of 19 skills and the four focus areas are stated.